**An agent for a startup CEO**

To show how the Claude Agent SDK's advanced features suit production environments, Anthropic's claude-cookbooks repository uses the scenario of an AI assistant serving the CEO of a startup. Governance, compliance and specialized expertise are what the agent's architecture is built around. The example lives in the notebook `01_The_chief_of_staff_agent.ipynb`, with supporting code in the `chief_of_staff_agent/` folder, and it is known as recipe 01, "The Chief of Staff Agent".